A 400 error from a dream cancellation on the Claude API is what you get when the target job is already `completed` or `failed`. Repeating a cancel on a dream whose status is `canceled` produces no error and simply hands back the same dream with nothing altered. Both outcomes come from `POST /v1/dreams/{dream_id}/cancel`, the Cancel a Dream endpoint for the asynchronous memory-store jobs of the Dreams API (research preview).